**`user_profile_ids`, `plugin_id` and `storage_capacity_reached`**

`user_profile_ids` is a filter for listing workspaces that was added in version 13.18.0 of the Anthropic C# SDK on 2026-12-07. Two other names arrived with it. `plugin_id` was added to organization skills analytics, and `storage_capacity_reached` was added as an error code on workspaces.